# Worked example: a weather tool, from icon to traced call

This example follows a `get_weather` tool through a Model Context Protocol (MCP) client built on specification 2026-07-28.

**Helping the user find the tool.** The weather server wants its features to stand out in the client's interface. The `icons` property is MCP's standardized means for servers to expose visual identifiers, adding visual context and making functionality more discoverable. The server attaches a logo to its `Implementation` to identify itself and a cloud image to the `get_weather` `Tool` to show its function. It could likewise give a `Prompt` an icon to display beside the template, or a `Resource` an icon marking its type.

**Choosing among icons.** The server supplies more than one cloud image, because multiple icons can serve different display contexts and resolutions. A compact tool list and a large detail view have different needs, and the client should select whichever icon suits its UI requirements best.

**Calling the tool with a trace.** The user picks the tool and asks about New York. To propagate OpenTelemetry trace context, the client places `traceparent` in `params._meta` next to the protocol fields. This non-normative request shows the result:

```json
{
  "jsonrpc": "2.0",
  "id": 2,
  "method": "tools/call",
  "params": {
    "name": "get_weather",
    "arguments": {
      "location": "New York"
    },
    "_meta": {
      "io.modelcontextprotocol/protocolVersion": "2026-07-28",
      "io.modelcontextprotocol/clientInfo": {
        "name": "ExampleClient",
        "version": "1.0.0"
      },
      "io.modelcontextprotocol/clientCapabilities": {},
      "traceparent": "00-0af7651916cd43dd8448eb211c80319c-00f067aa0ba902b7-01"
    }
  }
}
```

The `protocolVersion` and `clientCapabilities` keys are required on every request, and the `traceparent` value MUST follow the W3C Trace Context format.